Preparing a run and running it are separate tools for three B2B lead features available in Claude. Email lookups have `enrichley_prepare_email_finder_run` and `enrichley_run_email_finder`. Decision-maker searches have `enrichley_prepare_people_search_run` and `enrichley_run_people_search`. Similar-company searches have `enrichley_prepare_company_lookalike_run` and `enrichley_run_company_lookalike`. The three features are Email Finder, People Search and Company Lookalike, and all six tools come from the Enrichley plugin on the Claude marketplace.